A cloud architect wants Claude Code to move quickly on sandboxes but to handle the live cluster and the core network stack with care. Her current method is a reminder pasted into every session.

In auto mode, where a classifier reviews tool calls, the sensitivity slots of `autoMode.environment` name what the protective rules treat as high-risk. There are three. Sensitive data locations & audiences covers where sensitive material lives and who may receive it. Sensitive remote targets lists the namespaces, hosts, or containers that count as production. Protected IaC scopes lists the infrastructure resources whose apply or destroy should always require the user to name the change. She fills the last two in `~/.claude/settings.json`:

```json
{
  "autoMode": {
    "environment": [
      "$defaults",
      "Sensitive remote targets: the live-cluster namespace",
      "Protected IaC scopes: the core-network stack"
    ]
  }
}
```